**Q: Before I build a token spend chart from traces: does each token get reported on exactly one span?**

No. In Claude API OpenTelemetry traces, each request has its token usage on several of its spans. A single Messages API request traced by both the Anthropic SDK and the API produces an `anthropic.messages.create` client span, a server span of the same name, and one or more `anthropic.model_request` spans beneath it. A query that sums usage across every span in the trace therefore counts the same tokens more than once and overstates your spend. Design the chart's query so that each token is counted once.